# Troubleshooting: PR Steward stayed quiet on a bot's pull request

**Symptom.** A bot is listed under `bot_authors` in `.claude/skills/steward/SKILL.md` in a github.com repository, yet PR Steward, the Claude Code feature that attempts fixes on pull requests, didn't start by itself.

**Expected behavior.** On a listed bot's pull request, the trigger is a check that fails or times out on the latest commit. It has to happen within 24 hours after the pull request is opened, reopened, marked ready for review, or pushed to.

**Causes that affect the bot's pull requests generally**

- *The list includes `claude[bot]`.* PR Steward rejects the whole list, so remove that entry. The list holds up to 20 bots, meaning other services' accounts whose logins end in `[bot]`.
- *The **Runs for** setting is **Listed users only**.* Find it under the **Steward** switch on the **Claude Ship** page, and add the bot's login, such as `renovate[bot]`, to the listed users. This needs the Owner role or the Claude Ship Admin permission.

**Causes specific to one pull request**

| Situation | What to do |
| :- | :- |
| It was already open when PR Steward was turned on for the bot | Wait for the bot's next push, after which PR Steward can start, or comment `@claude steward` to start sooner |
| It's a draft, and **Steward** isn't **On (including drafts)** | Mark it ready for review, and also comment `@claude steward` if its checks have already failed |
| The author is `github-actions[bot]` | Comment `@claude steward` |
| GitHub's auto-merge is on | A person with write access can comment `@claude steward` |

PR Steward skips auto-merge pull requests on purpose, since GitHub could merge the fix before anyone reads it. Starting it by hand carries that same risk, and your branch rules decide whether the fix needs a review first. These causes are examples, and others exist.